**Is there a way to ask our members directly how they use Claude?**

*The spend charts are useful, but I'd love to hear from people themselves. Do I have to send around a form from some other tool, or does Claude Enterprise have something built in?*

Claude Enterprise has surveys for this. A survey is a set of short questions that you create in Analytics, and your members answer them inside Claude.

Surveys are a way to learn what members use Claude for and what it's worth to them. That gives you an account of where spend is going in your members' own words, alongside the usage and spend figures in Analytics.